The cold-start-interview skill of the law-student plugin, in Anthropic's claude-for-legal repository, instructs Claude to give law students and recent graduates a one-time reminder: check the school's honor code and the professor's AI policy before using the plugin on any graded work. The skill's stated reason is that most schools treat study tools as fine, while help with exams or graded papers is often restricted or prohibited. It describes the plugin as built for drilling, outlining, IRAC practice and exam forecasting, "not for producing work you turn in," and adds, "When in doubt, ask."